**My handler reads `id` and `processed_at` on every Managed Agents stream event and now fails on preview events. How do I tie those to a message?**

The live-preview events in Claude Managed Agents, `event_start` and `event_delta`, have neither an `id` nor a `processed_at` of their own, so handle them before the code that reads those fields. The only identifier they carry is the `id` of the event being previewed.

That one value links everything. For a given message, `event_start.event.id`, the `event_id` on every `event_delta`, and the `id` of the buffered `agent.message` that arrives after the model request finishes are always identical. If the `event_start` announces `sevt_01abc...`, its deltas reference `sevt_01abc...` and the final event has that `id` as well.